**Server-side fallback is not a guarantee of an answer**

Server-side fallback is a Claude API option for retrying a refused request on another model. It excludes some refusal categories, the named groups that declined requests fall under, and it never retries refusals in those categories. Having it configured therefore doesn't ensure that an answer comes back. When a refusal does get through, look at `stop_details.category`, and send your own retry to another model only if that category allows it.